**Submissions, insights and documentation tools in the Tally plugin**

The Tally plugin for Claude, listed in the Claude marketplace for creating Tally forms with AI, includes the tools `fetch_submissions`, `fetch_insights` and `search_documentation`. The first two names begin with `fetch` and refer to submissions and insights, and the third refers to searching documentation. They are three of the 24 tools listed for the plugin, each shown by name alone.